Two complaints reach the author of a command-line astronomy helper built on Claude Opus 5.6. Stargazers say that answers don't show word by word as promised, and nobody has decided how long the program should keep waiting for a reply.

Each complaint matches a best practice for Claude API streaming in Python. The first is to always flush printed output: adding `flush=True` to `print` shows tokens, the small pieces of the reply, immediately.

```python
with client.messages.stream(
    model="claude-opus-5-6",
    max_tokens=64000,
    messages=[{"role": "user", "content": "What causes a lunar eclipse?"}]
) as stream:
    for text in stream.text_stream:
        print(text, end="", flush=True)
```

The second is to use timeouts, set to values appropriate for the application. The author chooses the value by asking how long a person at the terminal can reasonably wait.